**Porting a preview client between SDK languages**

Moving a Claude Managed Agents (beta) preview renderer from Java to TypeScript adds one responsibility. The new code must hold its own map of in-progress previews and fold every `event_delta` into the entry stored under that event's `id`. The same is true when the target is Python or PHP. A port to Ruby, Go, or C# needs no such map, because in those languages, as in Java, the SDK accumulator helper keys previews by event `id` (`ID` in Go and C#) itself.